Dana builds an internal agent that must notice two things: when the server's set of tools changes, and when the project's config file is edited. She wants to see a complete message before she writes any code.

In the Model Context Protocol (MCP), version 2026-07-28, one `subscriptions/listen` request opens a notification stream for both:

```json
{
  "jsonrpc": "2.0",
  "id": 1,
  "method": "subscriptions/listen",
  "params": {
    "_meta": {
      "io.modelcontextprotocol/protocolVersion": "2026-07-28",
      "io.modelcontextprotocol/clientInfo": {
        "name": "ExampleClient",
        "version": "1.0.0"
      },
      "io.modelcontextprotocol/clientCapabilities": {}
    },
    "notifications": {
      "toolsListChanged": true,
      "resourceSubscriptions": ["file:///project/config.json"]
    }
  }
}
```

The `_meta` object carries the protocol version, the client's name and version, and its capabilities. The `notifications` filter holds Dana's two interests: `toolsListChanged` asks for `notifications/tools/list_changed`, and the URI in `resourceSubscriptions` asks for `notifications/resources/updated` about that file.